Transcript delivery in Enterprise Frontier Safeguards (EFS) is conditional. A Transcript is a readable copy of prompts and responses, and a customer's own bucket receives one only for a request that leads to a Safety Case, a record the customer's team reviews. Other requests leave no Transcript there. The missing Transcript isn't a guarantee of secrecy for the platform, the business serving the customer with Claude: a customer who holds the bucket and sends requests might still infer text the platform adds to them.